Update Work Item, a beta Claude API endpoint that merges metadata into a work item, can be called with curl at `api.anthropic.com`. The environment ID and work ID go in the path, the Claude API key goes in an `Authorization: Bearer` header, and the `-d` body holds the `metadata` patch:

```bash
curl https://api.anthropic.com/v1/environments/$ENVIRONMENT_ID/work/$WORK_ID \
    -H 'Content-Type: application/json' \
    -H 'anthropic-version: 2026-10-21' \
    -H 'anthropic-beta: managed-agents-2026-04-01' \
    -H "Authorization: Bearer $ANTHROPIC_API_KEY" \
    -d '{
          "metadata": {
            "foo": "string"
          }
        }'
```